A new matter in Anthropic's litigation-legal plugin (claude-for-legal repository) needs a slug, meaning its lowercase, hyphenated folder name, that is not already taken. Two locations count: the folder for open matters, `matters/<slug>/`, and the archive of closed ones, `matters/_archived/<slug>/`. When either already holds the name, the user is asked for another slug. This check is what the `matter-workspace` skill directs Claude to do before the intake interview whenever `/litigation-legal:matter-workspace new <slug>` is run.